**Our team is laying out next year's roadmap. What's the earliest date Claude Opus 4.8 could go away?**

May 28, 2027. Anthropic's commitment is that Claude Opus 4.8 (`claude-opus-4-8`) will be retired "not sooner than" that date, which falls one year after its release on May 28, 2026. Treat it as a floor. It is the earliest possible retirement and not an announced shutdown day. The model's status is "Active (legacy)", meaning it can still be called although Claude Opus 5.6 is now the current Opus model. If your roadmap has to be safe against the earliest case, schedule the move to Claude Opus 5.6 so that it finishes before May 28, 2027.